**A switch is off, but staff see no difference**

In mid-November 2026, an administrator at a parks department turns off chat for a team that should use only Cowork. Team members report that nothing changed in their app.

That result matches a notice that Claude for Government release 2026.11.05.1 added to the **Claude Desktop home** setting in the Admin Console. The notice said that from November 10, 2026, on Claude Desktop 4.29.0 or later, turning off **Chat in Claude Desktop** or **Advanced file analysis in Chat** has no effect for members who have Cowork.

The administrator should check two things: whether the team runs Claude Desktop 4.29.0 or later, and whether its members have Cowork. Where both hold, she can't rely on either of those two switches to take Chat or Advanced file analysis away from them.